A Claude Messages API request with `max_tokens` set to 0 has no room for a thinking budget, so it can't include `budget_tokens`. That limit rules out one combination of features. An application that relies on extended thinking (`thinking.type: "enabled"`, deprecated and meant for earlier models such as Claude Haiku 4.5) is unable to pair it with cache pre-warming.